Around every Claude call in a food-delivery support bot, someone has written a small stopwatch: record the start time, record the end time, log the difference. The team's other Go services show up in its observability platform, and the engineers want the Claude requests to appear there too.

The Anthropic Go SDK supports OpenTelemetry tracing. When the application registers an OpenTelemetry tracer provider, the SDK emits a span for each request that it sends. A span is the tracing record of one operation, here a single request from the SDK. Those spans can then be sent to an observability platform.

The condition is the registration. The bot's Go application has to register a tracer provider, and the spans then come from the SDK itself, which gives the team a per-request record in place of the hand-written timers.